**Is there a Claude Code plugin that gives me somewhere to jot notes during a session?**

Yes. Session Notes, a plugin listed on the Claude marketplace, provides a private notepad for each Claude Code session. You reach it with the `/notes` command. The listing describes the notepad as per session, so each Claude Code session gets its own notepad. According to the same listing, the notes are saved as a plain file on your computer and are never sent to Claude. The marketplace page for the plugin is at claude.com/marketplace/plugins/session-notes, where an "Add to Claude" link is offered.